**Q: We're on a Team plan and already export Cowork events with OpenTelemetry. I assumed that meant we could also pull up the transcript of a particular session whenever we ask for it. Is that right?**

No, those are separate capabilities with different plan requirements. Retrieving the transcripts of Cowork sessions on request is done through the Compliance API, and that requires an Enterprise plan. OpenTelemetry monitoring, which is available on both Team and Enterprise plans, exports events to your collector as a way to track Cowork usage and activity. On a Team plan you have the event export, but on-request transcript retrieval through the Compliance API needs Enterprise.